A freelance designer has two Claude logins, one personal and one from a client, and she has forgotten which of them her terminal uses. She wants Claude to operate a design tool that has no API, but the Claude Code CLI on her Mac offers no way to do it.

She needs computer use, delivered as the built-in `computer-use` MCP server, and it depends on the subscription. Computer use is available for Pro, Max and Ultra plans, and in public beta for Team and Enterprise plans. To confirm her subscription, she runs this command inside Claude Code:

```text
/status
```

If the plan doesn't include computer use, `/mcp` won't list the server. If it shows Team or Enterprise, two further conditions apply: Claude Code v2.1.336 or later, and an Owner having turned computer use on for the organization.